At checkout, a furniture retailer's assistant clears out every tool it no longer needs. The next request reports that a delivery-slot search from earlier has finished, and it fails with a 400 error although the same kind of report worked minutes before.

The cleanup withdrew too much. With async tools on the Claude Messages API, a request that carries a running result (a call still in progress) or a late result (a result for an earlier call, sent afterwards) needs the wait tool to be available after its last message. Without it, the request returns a 400 error. This matters most with mid-conversation tool changes, the beta feature whose `tool_addition` and `tool_removal` blocks add and withdraw tools as a conversation goes on. The fix is to exclude the wait tool from the cleanup, so it is available after the last message whenever such results are sent.